**Q: Which skills does the Zoom plugin's AI Team Chat bot need? Is the Meeting SDK mandatory?**

The Meeting SDK skill is optional. The "AI-Powered Team Chat Bot with LLM Integration" use case, part of the Zoom plugin in Anthropic's knowledge-work-plugins repository, lists four skills:

- **zoom-team-chat** is the primary skill and covers chatbot functionality.
- **zoom-rest-api** handles meeting creation and user management.
- **oauth** covers user authentication flows and is marked optional.
- **zoom-meeting-sdk** covers advanced meeting integrations and is also marked optional.

Meeting creation in this design belongs to zoom-rest-api rather than to zoom-meeting-sdk. In the scheduling example, zoom-team-chat receives the command and sends the confirmation, while zoom-rest-api creates the meeting in between.